On Monday morning a help desk lead at a design agency gets several tickets saying that chatting with Claude and working in Cowork look different from last week. He suspects a colleague changed an organization setting, but nobody remembers doing so.

The activity feed of the Claude Compliance API shows whether the organization's setting for the unified Chat and Cowork experience was changed. Turning it on is recorded as `org_chat_cowork_unified_enabled`, and turning it off as `org_chat_cowork_unified_disabled`. He calls the activities endpoint and passes the type in the `activity_types[]` filter:

```http
GET /v1/compliance/activities?activity_types[]=org_chat_cowork_unified_enabled
```

Because `activity_types[]` is an array, it can carry both names, so one query covers changes in either direction. It cannot be used together with `exclude_activity_types[]`.